# Briefing: final checks on an asset-comps analysis

**Subject:** the pre-submission checklist in `asset-comps/references/04-writing-style.md`, the style guide for asset-comps analyses in Anthropic's anthropics/life-sciences repository.

**What the checklist verifies.** Before submitting, Claude is told to confirm six things:

- Every quantitative claim is cited to its specific source, not a homepage, either inline or by reference number.
- Every therapy in development has its stage and trial ID cited.
- All approval dates and timelines are cited.
- Clinical endpoints and efficacy data link to trials or publications.
- URLs are specific and functional.
- Conflicting sources are acknowledged and resolved.

**When a reference number is acceptable.** Numbered references such as [1] and [2] are limited to four situations: one source is cited 5 or more times, several sources back a single claim, a URL exceeds 150 characters and would break reading flow, or a licensed database record has no public URL. A licensed record is listed in Sources with its database name, record ID and access date, and the text states that the figure is licensed data.

**What a patent link looks like.** The guide directs patents to Google Patents for accessibility, as `https://patents.google.com/patent/<publication number>`. A USPTO link serves as the alternative if the official text is needed.

**Errors to watch for.** The guide warns against "Studies show..." with no studies cited, a trial phase with no registry link, and an approval year with no link to the FDA announcement or label. It rules out Wikipedia, discussion boards and unreliable sources. It also warns against backfilling citations after writing; citations are to be added at the moment information is extracted.